Code that calls the Claude API's Admin API at `/v1/organizations/tunnels` can keep using those endpoints for now, since they stay available for the length of a migration window. They have been superseded, however, by a newer interface under `/v1/tunnels`. That successor is the Tunnels API, a research preview that needs `anthropic-beta: mcp-tunnels-2026-06-22` on its requests and can be altered with no deprecation period.